A second after pressing Enter, Noor remembers that a scratch file of debug output is still sitting in her working folder, and Claude Code is about to commit everything and send it up.

She typed `/ship`, the command that can commit her work, push her branch, and open a pull request as her. In a terminal it announces each step: before the commit, and again before the push, a line ending in `(esc to cancel)` says what's about to happen. The line doesn't wait for approval. To cancel, Noor presses `Esc` within a few seconds, before `/ship` continues automatically.

She can then set the file aside in her shell and run the command again:

```
git stash push -u -- <file>
```

If she cancels after the commit but before the push, the commit that `/ship` made stays.